**Q: I want to pull my organization's info from a Go program, but I don't have an organization ID handy. Where do I find it so that I can make the call?**

You don't need an ID for this call. In the Anthropic Go SDK (anthropic-sdk-go), `client.Organization.Get` accepts a single argument, a `context.Context`. There is no ID string and no params struct to fill in. The method requests GET /v1/organizations/me, a path that ends in the fixed word `me` instead of an ID placeholder, and it returns `(*anthropic.OrganizationInfo, error)`.

```go
// client is your SDK client, ctx is a context.Context
info, err := client.Organization.Get(ctx)
if err != nil {
	return err
}
// info is *anthropic.OrganizationInfo
```